**Settings that need the user's agreement**

Rajesh writes onboarding notes for a university research lab. The lab delivers its Claude Desktop on 3P settings from a bootstrap server, one of the ways to configure the Claude Platform on AWS provider besides the app, MDM and the Enterprise Admin Console. He wants to tell researchers which settings need their agreement.

With a bootstrap server, some keys require user consent. For this provider they include the keys for these fields:

- **Workspace ID** (`inferenceAnthropicAwsWorkspaceId`)
- The **AWS SSO** fields (`inferenceBedrockSsoStartUrl`, `inferenceBedrockSsoRegion`, `inferenceBedrockSsoAccountId`, `inferenceBedrockSsoRoleName`)
- **AWS profile name** (`inferenceBedrockProfile`)
- **AWS config directory** (`inferenceBedrockAwsDir`)
- **AWS CLI path** (`inferenceBedrockAwsCliPath`)
- Both **Helper script** paths (`inferenceCredentialHelper`, `inferenceCredentialHelperWindows`)

Every authentication method needs **Workspace ID**, so consent applies whichever method the lab picks. The lab uses AWS sign-in, so Rajesh's notes name the workspace ID and the four SSO values.